`browserbase/claude-cua-toolset` is the GitHub repository for the Browserbase toolset, one of three places holding partner code for the beta toolsets (browser and computer) in the Anthropic Python and TypeScript SDKs. The Browser Use quickstart is a folder, `examples/integrations/toolsets-for-claude`, within `browser-use/browser-use`. The E2B example is likewise a folder, `examples/anthropic-computer-use-orangehrm-js`, inside `e2b-dev/e2b-cookbook`.